A code-review tool shortens old diffs in the conversation before each new turn. On Claude Fable 5.1 the team's requests went through, and they plan to upgrade first and tidy up later, watching warnings in the meantime.

That plan fails on Claude Fable 5.2 and Claude Mythos 5.2. Both enforce the prefix check on every account; this check verifies that nothing before a replayed `thinking` block has changed. On Claude Fable 5.1 a 400 is possible but not certain. On the two newer models, an edited history is a 400 when `prefix_mismatch_behavior` is `"error"` and also when it is unset, which was observed on Claude Fable 5.2 both with and without the beta header.

The record-only mode, where an unset field yields a `thinking_mismatch_allowed` entry, doesn't exist on these two. Before upgrading, the team must stop editing the history or set `"drop_block"`.